**Storing legal documents for summary-based retrieval in Python**

Retrieval that ranks summaries needs three things kept together: a Claude client for model calls, the documents, and their summaries. One Python object can hold them as `self.client`, `self.documents` (dicts with an ID and content) and `self.summaries` (strings). Each document enters through a method taking two strings:

```python
def add_document(self, doc_id: str, content: str):
    # Adds a document to the index
    self.documents.append({"id": doc_id, "content": content})
```

The Claude Cookbook's "Summarization with Claude" guide, dated August 7, 2024, builds its Summary Indexed Documents example this way, in a class named `LegalSummaryIndexedDocuments` that receives the client in its constructor.